A freelance developer has been hired to build an online shop for a ceramics studio. The job involves stored data, product listings and a basket for purchases, and he is unsure whether to describe the whole thing to Claude Code, Anthropic's agentic coding tool, in a single message.

Anthropic's article "How to scale agentic coding across your engineering organization" recommends breaking complex work into sequential prompts, meaning a series of commands sent one after another. Each command should focus on one clear objective. The article's own example fits his project:

1. "Create the database schema"
2. "implement product catalog API"
3. "add shopping cart functionality"

The same article notes that new users sometimes give agentic tools overly broad tasks without sufficient context, which leads to frustrating results. Three separate prompts keep each request to a single objective.